**The current Claude model lineup**

Anthropic recommends 18 current models for the Claude API, and every one of them has Active status. They fall into five families:

- Claude Fable: versions 5.2, 5.1 and 5
- Claude Mythos: versions 5.2, 5.1 and 5
- Claude Opus: versions 5.6, 5.5, 5, 4.8, 4.7 and 4.6
- Claude Sonnet: versions 5.6, 5.5, 5 and 4.6
- Claude Haiku: versions 5.5 and 4.5

Active status does not mean that every account can call every model. The three Claude Mythos models (5.2, 5.1 and 5) are available to verified organizations only. None of the current Fable, Opus, Sonnet or Haiku models is marked with that restriction.

Token limits are nearly uniform. The context window is the amount of input a model accepts, and max output caps the length of what it generates. Seventeen of the 18 models offer 1M tokens of context and 128K tokens of output. Claude Haiku 4.5 is the exception, at 200K context and 64K output, so a job that exceeds either figure has to run on another current model.

Code identifies a model by its alias, a short ID such as `claude-sonnet-5-6`, and the alias is the recommended form for all 18. Claude Haiku 4.5 stands apart here as well: it alone also lists a separate full ID that ends in a date, `claude-haiku-4-5-20251001`.